Priya runs operations at a small translation agency and is writing a script to handle how new staff get asked to join the agency's organization on Anthropic's Claude API. Before she starts, she wants to know every action the script could take.

The Invites resource of the organization endpoints offers four operations, spread over two paths:

```
POST   /v1/organizations/invites               Create Invite
GET    /v1/organizations/invites               List Invites
GET    /v1/organizations/invites/{invite_id}   Get Invite
DELETE /v1/organizations/invites/{invite_id}   Delete Invite
```

The shorter path covers the whole collection: a POST there invites a user by email, and a GET lists the organization's invites. The longer path points at one invite through `{invite_id}`: a GET retrieves it, and a DELETE removes it when it is pending. Priya's script therefore needs two paths and three HTTP methods, POST, GET and DELETE.